**Q: Which TypeScript SDK version for the Managed Agents reference tool loop? My project pins an older one.**

You need `@anthropic-ai/sdk` 1.19.0 or later. That is the first version with permission policies on custom tools, so upgrade an older pin before adopting the reference custom tool loop for Claude Managed Agents (beta, under `client.beta.sessions`).

With those policies, an `agent.custom_tool_use` event has an `evaluated_permission` that tells your client how to treat the call. On `"allow"`, the client runs the tool and sends a `user.custom_tool_result`. On `"ask"`, the call needs a `user.tool_confirmation` first. On a deny, the client does nothing because the server answers the call itself. The package installs with:

```bash
npm install @anthropic-ai/sdk
```